**Q: If I reorder the model list for Claude Desktop, do users have to restart? And what happens to the model they had picked?**

Usually no restart is needed. From Claude Desktop v20.12914.0 (2026-12-31), a changed `inferenceModels` list reached a running app without one, unless a setting that needs a restart changed too.

The order affects users' choices. From that release, putting another model first replaced most users' earlier picks for new tasks and Code sessions. The exceptions are projects and Code folders that have a pick of their own, where that pick stays. Expect most people to find the newly first model selected the next time they start a task or Code session.